# Questions and answers: maintaining a deployment with `ant apply`

This file, `deployments/nightly.md`, declares a scheduled Claude API deployment that the `ant` CLI command `ant apply` keeps in sync:

```markdown
---
name: Nightly review
agent: ../agents/reviewer.md
environment_id: ../environments/cloud.yaml
resources:
  - path: ../memory_stores/review-notes.yaml
    access: read_write
schedule:
  type: cron
  expression: "0 3 * * *"
  timezone: America/Los_Angeles
---

Review any open pull requests. Start with the oldest.
```

**Do I need to edit the deployment after changing `reviewer.md`?**
No. Agent and skill references are pinned to the version that was just applied, so the deployment is updated in the same run as the agent.

**Does `access: read_write` survive when the path is resolved?**
Yes. A path inside an object is supported, and the object's other keys are kept.

**What happens when I delete a field from the frontmatter?**
It is cleared on the deployment if the API permits clearing it. Otherwise it retains its present value, as does any field that you never set.

**A run failed, the deployment paused itself, and now the apply is refused. Why?**
A pause or unpause is treated as an edit made outside the files, and automatic pauses are included. On CLI 2.18.0 and later, any pause or unpause since the last apply triggers the refusal, even one made by the server.

**Will `--force` resume the deployment?**
It won't. The flag clears the refusal and leaves the deployment paused. It also overwrites whatever else was changed outside the files, so check for such changes first and use the flag for that apply alone.

**Nobody edited or paused anything. Why was the deployment still refused?**
Check your CLI version. Some older releases misread the response's `async_tools` field as an edit, which updating to version 2.18.0 or later avoids.